An increase of about 23% in weekly tasks, measured over four weeks and within the same cohort of users, is one of the headline results in Anthropic's customer story on Runway. The story attributes the growth to satisfaction: people liked what they got back and gave the agent more to do. Running costs fell as well. The period in question was the four weeks after Runway made Claude Sonnet 5.5 the default reasoning layer of Runway Agent, its creative agent for directing media models.